Something has to carry a request from one hook to the following hook in the Anthropic SDK, and finally out over HTTP. Each middleware, which can be written as a function, is handed that something as a parameter together with the outgoing request. In a chain of a logging function followed by a timing function, the logging function's parameter leads to the timing function, while the timing function's parameter sends the request with the HTTP client because it comes last. This parameter is the next handler.